Learning when an agent has finished working toward a rubric can be handled by a notification in Claude Managed Agents. The sequence has three steps: define an outcome (a rubric describing success), let the agent run, and receive word once it is done. That notification is delivered by a webhook, a capability Anthropic announced together with outcomes and multiagent orchestration on May 19, 2026.